Users of Promptfoo can pick from a range of built-in test types or write tests themselves, and the summarization evaluation in Anthropic's claude-cookbooks repository does both. The count is three custom evaluations and one built-in test. The single test taken from Promptfoo as it comes is the contains method, while the three written for the guide are the scripts `bleu_eval.py`, `rouge_eval.py` and `llm_eval.py`.